# Choosing a credential for the Usage and Cost Analytics API

The Usage and Cost Analytics API (beta) reports historical token usage and cost for an organization. The credential to send depends on your organization type and platform. Find your case below.

**Your company has a Claude Console organization.** Use a Console Admin API key or another Admin API credential. An access token with the `org:admin` scope is one such alternative.

**You have a Claude Enterprise organization.** Use a key that carries the `read:analytics` scope. The primary owner first turns on the Analytics API in claude.ai and then creates the key in claude.ai.

**You need figures across the child organizations of a parent organization.** Use a `read:analytics` key created at the parent organization level.

**You work on Claude Models on Google Cloud (Anthropic managed) or Claude Platform on AWS.** Requests use that platform's own credentials, in place of an Admin API key or a `read:analytics` key.

**You have an individual Claude Console account.** Such an account can't create an Admin API key. Set up an organization first on the Organization settings page of the Console, at `platform.claude.com/settings/organization`. If your company already has a Claude Console organization, you can use the Admin API with that organization.

**Your organization is on the claude.ai Team plan.** The Admin API isn't available to organizations on this plan.

The choice of credential between Console and Enterprise doesn't change the rest of the integration. Both organization types share the same endpoints, parameters, and response fields. An Enterprise organization can additionally break usage and cost down by claude.ai project and project tag for chargeback.